**Hobby project: I photograph my grandmother's recipe cards and want ingredient lists back. Is Claude Fable 5 text-only?**

Only on the output side. Claude Fable 5 accepts both text and images as input, and what it returns is text. Your project fits that shape: send a photo of a card along with written instructions, and the ingredient list comes back as text.

Text and images are the two listed input types, and text is the single listed output type, so don't plan on getting a picture back. On the Claude API the model ID is `claude-fable-5`. It's a legacy model, so consider Claude Fable 5.2, the current Fable model, for a new project.